A spreadsheet assistant wants Claude to work harder on complex formulas and go lighter on formatting questions within one long session. The developer worries that adjusting this dial will discard the stored conversation prefix.

The dial is the effort setting, `output_config.effort`, and it interacts with prompt caching on the Claude API. Changing its value can invalidate cached message blocks, and on some models the tools and system caches too. Two cases leave the cache alone. Setting effort explicitly to the model's default is equivalent to omitting it, so that edit does not invalidate anything. On models that support per-message effort, an effort change carried in a `role: "system"` message inside `messages` leaves the cached prefix intact. On such a model, the assistant should deliver its mid-session adjustments through that system message and keep the request's `output_config.effort` value unchanged.